Claude's newer tokenizer, the one in Claude 4.7 and later models and in Claude Mythos Preview, encodes text into approximately 30 percent more tokens than earlier Claude models produce for the same text. Tokens are the smallest individual units of a language model. A count measured on an earlier model is therefore too low for these models. The 30 percent figure is approximate, so use token counting with the model you plan to use when the exact number matters.